# Troubleshooting: Claude Tag Can't Reach a Tool from a Slack Channel

**Symptom.** You mention `@Claude` in a Slack channel and ask for something from an outside system, such as the issue tracker, and Claude has no access to it. This entry applies to Claude Tag, the Slack product on Team and Enterprise plans.

**Background.** A newly launched Claude Tag has no access of its own to any of the organization's external systems. Services are connected after launch, and repositories are granted to the Claude GitHub App. What Claude can reach also starts with the channel you are writing in, so check the channel where the request failed.

**Check 1: ask Claude.** The quickest test is a message in that channel:

```
@Claude what can you access from this channel?
```

**Check 2: look at the connections.** Connections are the external services an admin has connected for a channel. If you are signed in to your Claude organization, click **Configure** in the footer of any Claude reply in the channel to list them. In an org-shared channel, replies carry no Configure link, so use the question in Check 1 there.

**Fix A: have the service connected.** An Owner or a Claude Tag admin configures connectors for all of Slack, for one workspace, or for one channel. Ask one of them to add the missing service.

**Fix B: use your own connector.** If the service is a connector on your claude.ai account, Claude can use it after you allow it. These personal connectors are separate from the admin's configuration and serve your own requests.